Hand-porting protocol types into her team's in-house library, Mei keeps wondering which fields of the "run this tool" parameters belong in a base type and which belong only to tool invocation.

The Model Context Protocol (MCP) schema, version 2026-07-28, draws that line for her. `CallToolRequestParams`, the parameter type of a `tools/call` request (the method a client uses to invoke a server's tool), inherits three fields from `InputResponseRequestParams`: the required `_meta` (a `RequestMetaObject`), the optional `inputResponses` (an `InputResponses`) and the optional `requestState` (a string).

It then adds two fields of its own. `name` is a required string giving the name of the tool, and `arguments` is an optional object holding the arguments for the call. To mirror the schema, Mei puts the first three fields in `InputResponseRequestParams` and declares only `name` and `arguments` on the derived type.